`claude-opus-4-5` is a deprecated model ID with an end date: Claude Opus 4.5 retires on 2027-01-22. That date applies to the Claude API, Claude Platform on AWS, Claude Models on Google Cloud (Anthropic managed) and Microsoft Foundry. Amazon Bedrock and Claude Models on Google Cloud (Google managed) set their own schedules. Code that uses this ID should move to `claude-opus-5-6` (Claude Opus 5.6).